**Q: Go SDK, beta Files: how do I upload a file and then see what's been uploaded?**

Upload with `client.Beta.Files.Upload`, which takes a context and an `anthropic.BetaFileUploadParams` value. The Anthropic Go SDK sends it as POST /v1/files, and you get back `*anthropic.BetaFileMetadata` for the uploaded file. To see your files, call `client.Beta.Files.List` with `anthropic.BetaFileListParams`. That is a GET on the same /v1/files path, and it returns a page of metadata records, typed `*pagination.PageCursor[anthropic.BetaFileMetadata]`, instead of a plain slice.

```go
// uploadParams is your anthropic.BetaFileUploadParams
meta, err := client.Beta.Files.Upload(ctx, uploadParams)
if err != nil {
	return err
}

page, err := client.Beta.Files.List(ctx, anthropic.BetaFileListParams{})
if err != nil {
	return err
}
_, _ = meta, page
```

Neither method takes a file ID.